Comparing numeric HTTP statuses is not the only way to sort Claude API errors. Each error also has a named type string, for instance `"overloaded_error"`, and code can branch on that name. The Claude SDKs make the string available on every subclass of `APIStatusError`, the class for non-2xx responses, through a property called `.type`. Java spells the accessor `.errorType()` and Go spells it `.Type()`.